The execution-investigation agent in Anthropic's guide "The AI Investment Firm" has read-only access to logs, tick data and configuration. Once it has gathered evidence about a trading problem and ranked the likely causes, it takes one more step: it proposes a fix. The proposal arrives as a pull request, which an engineer reviews.